Moving thousands of records from an old system, a data engineer finds that linking them one pair at a time takes far too many requests. HubSpot's v4 associations API offers batch endpoints under `/crm/v4/associations/{from}/{to}/batch/`, described in the API reference of the HubSpot plugin in Anthropic's claude-tag-plugins repository. All three are `POST` calls, and each has its own body shape:

```
batch/read     {inputs:[{id}]}
batch/create   {inputs:[{from:{id}, to:{id}, types:[...]}]}
batch/archive  {inputs:[{from:{id}, to:[{id}]}]}
```

The size limits differ: `batch/read` takes a maximum of 1000 inputs, while `batch/create` takes a maximum of 2000. For 5,000 new links, the engineer therefore needs at least three create calls. The `to` field also changes shape: it is a single object in `batch/create` and an array in `batch/archive`.